**Letting a user talk while tool calls are open**

A chat application on Claude Managed Agents can pass along what a user types without waiting for pending tool calls to finish, provided the session was created with async tools. Two habits make this work. Input is collected separately from the stream-reading loop, and no message is held back on account of unanswered calls. Each one goes to the session immediately through `events.send`.